# Incident review: the second answer that never counted

**Product:** the Safety Cases API, a beta part of the Compliance API on Claude Platform. A Safety Case is a set of flagged messages that Anthropic sends an organization to investigate and answer.

**What happened.** Two analysts picked up the same Safety Case without noticing each other. The first concluded `no_violation` and delivered that response to Anthropic as a file. A day later, with the Safety Case already closed, the second concluded `violation` and sent a valid response through the API. The API returned a 400 error with `error.details.error_code` set to `case_closed`.

**Why the API refused it.** Anthropic accepts a response by either route, API or file, and counts whichever arrives first. That first response closes the Safety Case, and a closed Safety Case can't be given a different answer. The second analyst was still inside the response window, which runs 7 calendar days from the Safety Case's `created_at`, but the time left didn't matter. The window allows one response, sent after the investigation, with no later edits.

**What the second analyst should have seen.** When the API accepts a response, it returns a 200 status and the closed Safety Case, with `status.reason.type` set to `responded`. That confirms that Anthropic received the response. `case_closed` means that a valid but different response reached a Safety Case that was already closed.

**Changes we made.**

1. Each Safety Case has one owner, who alone may respond by either route.
2. Disagreements between analysts are settled before anything is sent.
3. Our tooling still retries after a dropped connection, but only with the identical response. An exact repeat returns 200 and changes nothing, so that retry is safe.